**Is `model` the only thing `group_by[]` takes?**

*Every snippet I've saved for the Claude usage report says `group_by[]=model`. Hoping there's more.*

There is. On `/v1/organizations/usage_report/messages`, `group_by[]` also takes values such as `inference_geo` (data residency) and `speed` (standard or fast mode). Every dimension the endpoint can filter on is available for grouping too: API key, workspace, model, service tier, context window, data residency, or speed.

The parameter can be repeated to group on more than one dimension at once:

```text
group_by[]=speed&group_by[]=model
```

That pair separates standard from fast mode usage for each model. The endpoint is part of the legacy Usage and Cost API for Claude Console organizations. The beta Usage and Cost Analytics API, recommended for new integrations, offers more grouping and filtering dimensions.